**How to extract and apply brand tokens during smb-onboard**

The smb-onboard skill in Anthropic's Small Business plugin has Claude pick up an owner's brand tokens, meaning the colors and font used to style artifacts, from the business's website. The skill's website-research reference lays out the procedure that Claude is told to follow.

1. **Find recurring colors.** Pull the two or three colors that actually repeat across the site. They are usually visible in a header, a button or a logo background.

2. **Look for a declared font.** Note any font-family declared in the page's own stylesheet. For both colors and font, take only what is structurally present in the site's CSS or repeated markup. Do not invent a palette from a single photo.

3. **Check the font against Google Fonts.** A declared font is applied only if it resolves there. When it does not, skip it and keep the house default silently. Never fight the CSP (content security policy), and never show a broken font as if it worked.

4. **Ask the owner.** Put the brand finding in the same message as the business summary. The rule is "Apply only on a yes": wire the colors and font into the welcome artifact's tokens, governed by `shared/artifact-style.md`, only if the owner confirms. The colors then feed the welcome artifact and every artifact that follows it.

5. **Store the finished values.** Write the resolved values, not the raw scrape, into the Brand colors and Logo fields of the `## Business context` block, using the format in `onboard-checklist.md`. Every later skill's artifact can then read the same finished tokens without deriving them again.